`/sc-publish` is the command in the StoreConnect Agent Skills plugin, listed in the Claude marketplace, that publishes one staged change. It works through four steps in order: review, explicit human approval, submit, and then verify live. When deployment planning or cache rules are needed, its description points to the `storeconnect-sync-deploy` skill.